**What do I agree to by contributing to an official MCP extension repository?**

*About to open a PR. What rights am I granting?*

Under SEP-2133 (the Model Context Protocol extensions proposal, created 2025-01-21, as accepted), you represent that you have legal authority to grant the rights and that the work is original or you have sufficient rights to submit it. You grant the Linux Foundation and recipients of the specification a perpetual, worldwide, non-exclusive, no-charge, royalty-free, irrevocable license to reproduce, prepare derivative works of, publicly display, publicly perform, sublicense and distribute the contribution, and to make, have made, use, offer to sell, sell, import and otherwise transfer implementations. No other patent, trademark, copyright or intellectual property rights are granted, whether by implication, waiver or estoppel.